A developer is adding Claude to a plant-care app. On her iPhone the keyless authentication works, but the same build cannot verify itself when she runs it in the Simulator on her laptop.

This is expected. The app uses App Attest, which lets a genuine iOS or macOS installation obtain an access token for the Claude API through the beta Claude for Foundation Models Swift package. App Attest needs a physical device. The Simulator cannot perform it, and neither can hardware that lacks a Secure Enclave.

The fix is to use a different credential for each setting. While she develops in the Simulator, the app should authenticate to the Claude API with an API key. To exercise App Attest itself, she runs the build on a physical device that has a Secure Enclave.